**Q: When is it worth writing my own entrypoint for a per-session sandbox rather than keeping the CLI one?**

Two needs call for it in Claude Managed Agents self-hosted sandboxes (beta): the sandbox has to serve custom tools, or it has to use memory sync settings other than the defaults. In either case, swap the `ant beta:worker run` entrypoint for a program built on the SDK.

That program constructs an `EnvironmentWorker` and calls `handle_item()` in Python, `handleItem()` in TypeScript, or `HandleItem()` in Go. The method reads the same `ANTHROPIC_*` variables that a spawn script forwards, and the worker authenticates with the work item's secret, the credential issued for that session.